A long Claude API conversation may be altered on the server: the API can compact it, apply context editing, clear thinking or insert text of its own. Replayed thinking blocks are not invalidated by any of this, and such changes need not be investigated as edits. The explanation is the input used by the preserved-thinking check, which examines the request in the form the client submitted rather than the form the API rewrote.